**Q: I always assumed RAG means embedding the user's question, running one vector search and handing the hits to the model. Is there any reason to search more than once?**

One search works, but it can be improved on. In the Claude Cookbook's Python tutorial on retrieval-augmented generation (RAG) with Pinecone, dated February 18, 2024 and written for claude-2.1, the first query embeds the raw question about science gifts for a daughter and gets good matches. The tutorial then goes further. Claude generates diverse search keywords from the question, each keyword is embedded separately, and the Pinecone index is queried once per keyword. All the matches are pooled into one list. Searching from several keywords covers the index more widely and with more variety, which brings back more relevant product descriptions for the answer.